Standard calls that generate a Claude response are eligible, and Covered Models are subject to restrictions. Those two statements together describe how the Claude Messages API, Anthropic's direct model prompting interface, stands with respect to zero data retention (ZDR). Reading only the first half would overstate the coverage, since the Covered Models restrictions are part of the Messages API's ZDR eligibility.